**We call Claude Mythos 5.1 through the Messages API today and handle classifier refusals there. Is Mythos on the refusal list for Managed Agents too?**

It isn't. On the Claude API, all three Claude Mythos models (Claude Mythos 5.2, Claude Mythos 5.1 and Claude Mythos 5) are listed for classifier refusals in the Messages API, where the feature's status is Available. None of them appears in the Managed Agents list, where the status is Beta. A classifier refusal is the response you get when a safety check on the request or response declines it, marked by a `stop_reason` of `refusal`. The Managed Agents list is made up of Claude Fable 5.2, Fable 5.1, Fable 5, Opus 5.6, Opus 5.5, Opus 5, Sonnet 5.6, Sonnet 5.5 and Haiku 5.5.